`free-shipping-price` is a skill included in Product Pricing for Etsy, a Claude marketplace plugin for Etsy sellers. It works out the Etsy price of an item when shipping is included in that price. It also shows what free shipping does to profit in two cases: for one item, and for several items in one order. The skill is meant for use when a seller wants to offer free shipping.